**Instructions on demand and access to outside services**

When Claude loads a set of instructions because the task at hand needs them, it is using a skill. When Claude makes use of a service outside itself, the piece that allows this is a connector. Both can arrive together in a plugin, which is the package able to carry skills and connectors. A collection of such plugins is what makes up Claude Science inside Claude.